Wen maintains a web API and has set up Claude Code to format code after every change. She wonders why one small bug fix uses so much of the session's room when she typed a single sentence.

Claude Code's context window holds everything Claude knows about the session, and it grows as Claude works. Each file read adds to it. Path-scoped rules, meaning rule files with `paths:` frontmatter, load automatically alongside the files they match. Her formatter runs as a PostToolUse hook that fires after each edit, and its output enters context too.

In an illustrative example session, reading `middleware.ts` cost 1,800 tokens, the rule `api-conventions.md` cost 380, and two Prettier hook outputs cost 120 and 100. The file reads were far larger than the rule or the hook output. Wen's own counts will vary with file lengths.